**Q: What does this mean? `tool_choice: type "tool" and "any" are not supported for this model.`**

The Claude model you called doesn't support forced tool use, which is setting `tool_choice` so that the model has to call a tool. The Claude API returns this message as a 400 `invalid_request_error` for either of these values:

```json
{"type": "any"}
{"type": "tool", "name": "..."}
```

Such models accept two other types: `auto`, which is the default, and `none`. The restriction also covers the token counting endpoint. If you count tokens before sending a request and reuse the same forced `tool_choice` there, that call fails with these models as well, so change the value in both places.